**Q: My request for a Claude Tag Bundle's credentials came back 403, and I only log the status. How do I find out which problem it actually was?**

Read the response body and look at `error.details.error_code`. On the Claude API's beta List Bundle Credentials endpoint, that nested field holds the specific code, for example `api_key_scope_missing`. The status alone can't tell you, because all four of this endpoint's specific errors share HTTP 403. The other three are `claude_tag_writes_not_enabled`, `compliance_configuration_restricted` and `organization_level_scoped_api_key_required`. Add `error.details.error_code` to your logging next to the status, and branch on it in code if you handle these cases differently.